**We run Claude Code on Amazon Bedrock at v2.1.304. I thought that version was all MCP tasks needed, so why don't we get them?**

That version covers only part of the picture. Anthropic has to have turned on MCP tasks (long jobs that an MCP server runs itself) for your kind of session, and terminal CLI sessions, Agent SDK sessions and GitHub Actions runs have them from v2.1.304. A stricter rule applies when feature-flag fetching is off, which is the case on Amazon Bedrock, for example, or with telemetry turned off. Then you need Claude Code v2.1.317 or later, and the session must be an interactive terminal one. Update, and run it interactively in a terminal. The other conditions, such as server support for tasks, still apply.